Some requests in a chess-coaching app run out of room before any explanation of the position appears. The app calls Claude Sonnet 5.6 at `max` effort with a small output limit.

The cause is how the limit is counted. On Claude Sonnet 5.6, the tokens the model spends thinking count toward `max_tokens`, and the model can hit that ceiling before it starts its answer. This is especially likely at `max`, the top level of the effort parameter, which sets how many tokens Claude spends on a response.

The developer has two fixes. One is to choose a lower value for `output_config.effort` in the Messages API request. The other is to raise `max_tokens`, which can go as high as 128,000 tokens; a large limit calls for streaming the response. The field is spelled `maxTokens` in the Java and PHP SDKs and `MaxTokens` in C# and Go.